**Replacing a spreadsheet of container names**

An operator at a parcel-locker company keeps a hand-made list of which container or pod belongs to which agent session, and it is usually out of date. Self-hosted Claude Managed Agents already labels these resources, so a session ID is enough to find a sandbox.

- On Docker Compose, filter containers with `label=cma-server.session=<session ID>`.
- On GKE, select `sandboxes` in the `cma` namespace with `anthropic.com/session-id=<session ID>`.
- On other Kubernetes, use the same label on `sandboxclaims`.
- To list sandbox pods, use `anthropic.com/role=sandbox`.

A GKE lookup looks like this:

```bash
kubectl -n cma get sandboxes \
  -l anthropic.com/session-id=sesn_local_011CZkZAtmR3yMPDzynEDxu7 \
  -o jsonpath='{.items[*].metadata.name}'
```

When a session lookup matches nothing, check the ID, then the Docker host or the namespace. On Kubernetes, an empty result also occurs minutes after a session ends, once its sandbox has been deleted, although its pod may still show `Terminating`.